The admin screen of a wine cellar inventory app needs a "quick or thorough" slider for its pairing advice, which comes from Claude Sonnet 5.6. The developer planned to map "quick" to no reasoning and "thorough" to a large token allowance, using these two Anthropic PHP SDK values:

```php
thinking: ['type' => 'disabled'],
thinking: ['type' => 'enabled', 'budgetTokens' => 8000],
```

Both fail. Thinking is always on for Claude Opus 5.5, Claude Opus 5.6 and Claude Sonnet 5.6, and these models reject disabled thinking and a thinking budget alike with a 400.

The control for thinking depth on these three models is the effort setting in the `outputConfig:` argument. The slider should change effort, whose default here is `medium`, while `thinking:` is either left out or set to the equivalent `['type' => 'adaptive']`.